Swapping `claude-opus-5-6` for `claude-haiku-5-5` or `claude-sonnet-5-6` does not take away direct access to remote Model Context Protocol (MCP) servers from the Messages API, because all Claude models are supported. It does not change the release status either: every model gets the capability as a beta. The same holds whether the request goes to Microsoft Foundry, Claude Models on Google Cloud (Anthropic managed), Claude Platform on AWS, or the Claude API. The feature that provides this access is called the MCP connector.